Tearing down everything a configuration directory manages, meaning all of that directory's infrastructure, has its own command in the Turf plugin. Turf is an infrastructure-as-code tool built on OpenTofu and used from Claude Code. The teardown command will not run unless the user types it, and it is called `/turf:destroy`.